**Telling Claude what to always flag and what to skip**

"Don't comment on generated code" tells Claude what to leave alone in a pull request, while "any new API route must have an integration test" names something it must always raise. Style guidelines from a company or team fit alongside these instructions, as do conventions of a language or framework that linters miss. For Code Review for Claude Code, which reviews GitHub pull requests on Team and Enterprise plans, all of these rules go in a root-level file called REVIEW.md.